A record of where a product beats generic competitors can be built one real scenario at a time. It begins with a single situation the founder has seen in their vertical that a generic rival would get wrong, written up with Claude Code as a dedicated test case rather than a unit test. Similar cases join the collection as they appear. Anthropic's Founder's Playbook proposes this exercise and says of the outcome, "Your test suite becomes a map of your moat."